Two analysts at an agricultural co-op ran the crop-yield agent at the same moment, and one run overwrote the other's `results.csv`. The home-made setup executes every command in one shared container, and the developer has been patching it with per-user folders.

Self-hosted Claude Managed Agents on Kubernetes separates the runs. Its `cma-sandboxes` Helm chart, one of two in the release archive, runs a dispatcher and the sandbox pods in the namespace `cma`. The dispatcher polls the server for work and gives each session a sandbox pod of its own. Inside that pod, a worker runs the agent's shell and file tools.

For the co-op, each analyst's session gets a separate pod. The server that the dispatcher polls comes from the other chart, `cma-server`, which is installed first and runs in the namespace `cma-server`.